**I'm writing an intake check for PDFs before they reach the Claude API with citations turned on. Which ones should it flag as uncitable?**

Flag any PDF that is only a scan, meaning pictures of pages with no extractable text. The citations feature of the Claude API, which returns the passages that support each claim in an answer, handles a PDF by extracting its text and chunking that text into sentences. Claude can't cite images, so a scanned document with nothing to extract can't be cited.

The useful test for your check is therefore whether the file contains text content, since that is what the PDF document type is meant for. A file extension alone doesn't tell you. PDFs with extractable text can be cited, and their citations point to page numbers.